**Pairing an MCP call with its output**

To match a remote tool's output to the call that produced it, compare two identifiers. With the beta MCP connector, which links the Messages API to remote Model Context Protocol (MCP) servers, the call block (`mcp_tool_use`) has an `id`, and the output block repeats that value in `tool_use_id`. The output block also has `is_error` and a `content` array. That array contains `text` blocks and can include `image` blocks if you get images from MCP tools. This output block has the type `mcp_tool_result`. In the Python SDK, given a `response` from `client.beta.messages.create`:

```python
results = {
    block.tool_use_id: block
    for block in response.content
    if block.type == "mcp_tool_result"
}
```